**The `global.` and `us.` model ID prefixes on Amazon Bedrock**

On Amazon Bedrock's `bedrock-runtime` endpoint, the prefix of a Claude model ID selects how the request is routed. `global.anthropic.claude-opus-4-6-v1` uses global cross-region inference, which routes dynamically to regions with available capacity. `us.anthropic.claude-opus-4-6-v1` uses the US regional endpoint (CRIS), which keeps routing within that geography. Both IDs share one base model ID, and the rest of the request, such as `max_tokens` and `messages`, stays the same.

```text
global.anthropic.claude-opus-4-6-v1   (global endpoint)
us.anthropic.claude-opus-4-6-v1       (US regional endpoint)
```